Chloe manages a footwear shop and has two pictures: a creator at home and a product shot of a beige shoe. She wants a model prompt to copy that puts the shoe in the creator's hands without disturbing the room.

The QuickDesign skill's avatar reference, in the quickdesign plugin of anthropics/claude-plugins-community, gives this as its correct setting-locked prompt for `nano-banana-2`. `@Image1` is the creator photo and `@Image2` is the product:

```
Edit @Image1 to add a beige low-top sneaker matching @Image2 EXACTLY,
held with both hands at chest level. Keep the room, lighting, outfit,
hair, makeup, jewelry, and pose framing unchanged from @Image1.
```

The prompt names what stays fixed without describing it. The guidance is "Trust the reference. Describe only what's NEW." According to the reference, verbose, scene-prescriptive prompts inadvertently trigger compose mode, in which the model renders a fresh image instead of modifying the photo.